Lena publishes her team's Claude Code plugins from a server that accepts only short-lived tokens, and a pasted token expires before colleagues use it.

Claude Code 2.1.238 (August 20, 2026) brought `headersHelper` to plugin marketplaces. Set on a url marketplace or on a catalog entry, it runs a command that mints HTTP headers, such as a short-lived token, for catalog fetches and same-origin archive fetches.

A catalog entry's `headersHelper` has limits. It runs only when someone installs or updates that plugin, and only after its command is shown. `claude plugin install` and `claude plugin update` ask `[y/N]` at that point. Lena's colleagues read the command and answer the prompt, or pass `-y` to skip the question.